# Which models a user can pick in Claude Desktop on 3P

Claude Desktop on 3P (third-party) is set up through managed-configuration keys. Two of its model features are easy to confuse: the deny list, which removes models, and the model catalog, which only describes them.

## The deny list

`deniedModels`, shown in the app as "Disabled models", is an array of strings available since version 20.10192.0. A model named in it is off even when the administrator's model list, `inferenceModels`, contains it. Everything else remains usable, and that includes new models.

Each string is read in one of four ways:

| Entry | What it turns off |
| - | - |
| `opus`, `sonnet`, `haiku`, or `fable` | The whole family |
| `claude-opus-5-5` | That version, whatever its date or provider prefix |
| `claude-opus-5` | Every 5.x version |
| Any other text | Only the model or deployment with exactly that name |

A deployment that carries a name of its own is also matched through `behavesAs`, the field of an `inferenceModels` entry that states which Claude model sits behind an ID the app cannot identify.

Three places fall outside the key's reach: the Microsoft 365 add-in, Claude Code run in a terminal, and sub-agents where an SSH host starts Claude Code through its own launcher.

## The catalog

Anthropic's signed model catalog gives the model picker its names, descriptions and effort options. It never changes which models people can use, so switching it off with `modelCatalogEnabled` is no substitute for `deniedModels`.

The catalog does have one further job. On the Claude API, also on AWS or Google Cloud, it names the default model when `inferenceModels` is not set. With `modelCatalogEnabled` off, the copy bundled with the app names that default instead.